An IT manager named Tobias supports a group of sister companies, each with its own Claude organization and Microsoft setup. He wants to know which of them can keep Claude away from documents that carry certain Microsoft Purview tags.

The feature is sensitivity label blocking, which stops Claude from working with content that has chosen Purview sensitivity labels. It is in beta for Enterprise plans, so he starts by checking each company's plan. He then checks the exclusions, because label blocking isn't available to:

- organizations that have enabled HIPAA
- organizations with FERPA terms
- organizations with zero data retention terms
- hybrid deployments
- government and national clouds

One of the companies runs a hybrid deployment, so it can't use the feature even on an Enterprise plan. An Enterprise company with none of these conditions can go ahead.